An account manager at an advertising agency gets a message from a client that sells running shoes: "How much of the conversation do we own compared with our rivals, and do AI answers ever point to us?" She has Conductor added to Claude and wonders whether this is the sort of question it is meant for.

It is. The Claude marketplace listing for the Conductor MCP server says it should be invoked when users request share of voice, competitive benchmarking or AI search insights, specifically when they are looking for citations, brand mentions and market share. The client's first question concerns share of voice and benchmarking against competitors. The second concerns citations and brand mentions in AI search. Conductor fits both because, by its listing's description, it retrieves proprietary metrics on a brand's visibility, sentiment and rankings on traditional and AI search engines.